# Questions and answers: missing claude.ai connectors in Claude Code

**Should my claude.ai connectors load without any setup in my settings files?**
The setting `disableClaudeAiConnectors` defaults to `false`, so Claude Code fetches your claude.ai MCP connectors unless something turns them off.

**Our project's `.claude/settings.json` sets the key to `false`. Why are connectors still off?**
A `false` is the same as unset. The key is allowed in user, project, local and managed settings, and a `true` in any one of them applies. A project-level `false` can't override a `true` at the user or managed level. Look in each file for this:

```json
{
  "disableClaudeAiConnectors": true
}
```

**No file sets `true`. What else turns them off?**
The environment variable `ENABLE_CLAUDEAI_MCP_SERVERS`, when set to `false`, turns connectors off for one session. No value of the setting reverses that, and the variable likewise can't re-enable connectors that the setting turned off.

**Why does a server that I passed with `--mcp-config` still load while connectors are off?**
`disableClaudeAiConnectors` covers only the connectors that Claude Code fetches itself. Servers passed explicitly with `--mcp-config` are unaffected by it.

**Only one connector is missing. Where do I look?**
Check `deniedMcpServers` in user and managed settings. Its `serverName` entries accept a connector's display name, such as `"claude.ai Slack"`, which is how individual connectors are blocked without turning all of them off.